Token estimates in the support-desk runbook of anthropics/single-agent-loop-kit cover the eval runs and nothing else. The tokens that Claude Code itself uses while reading and editing the example are left out of them. The estimates also stay in tokens and are never turned into money, because prices differ from one model to another.